**I work in marketing, not in a research department. I assume the Euromonitor Passport connector for Claude is only meant for dedicated market researchers?**

That assumption is too narrow, because marketing is one of the named audiences. The Claude marketplace listing for Euromonitor Passport says the connector is designed for five kinds of professionals: those in insights, strategy, research, marketing, and consulting. Researchers are one group among the five. The connector brings Euromonitor International's global market intelligence into Claude and takes market questions in natural language. A marketer would need the same access as any other user, namely an active Euromonitor Passport subscription that covers the industries and geographies being queried.